**Q: React Native is just JavaScript, so `@anthropic-ai/sdk` should work inside my mobile app, right?**

No. The Anthropic SDK for TypeScript does not support React Native at this time, even though the app's code is JavaScript or TypeScript. Support depends on the runtime as well as the language.

The SDK provides access to the Claude API from server-side applications. Its supported runtimes include Node.js 20 LTS or later (non-EOL versions), Deno v1.28.0 or higher, Bun 1.0 or later, Cloudflare Workers, the Vercel Edge Runtime and Nitro v2.6 or greater. Code that uses the SDK for your mobile project belongs on one of those rather than in the React Native app. To register interest in another runtime environment, open or upvote an issue on the SDK's repository.